**Q: My Zoom bot keeps failing to join with `MEETING_FAIL_OBF_OWNER_NOT_IN_MEETING`. My guess is that nothing is broken and I should wait and try again. Is that right?**

Yes. The Meeting SDK Bot (Linux) guide, part of the partner-built Zoom plugin in the anthropics/knowledge-work-plugins repository, lists this error with the action RETRY. The bot joins "on behalf of" (OBF) a Zoom user by presenting that user's OBF token, and that user is called the token's owner. The error means the owner is not in the meeting yet and might join soon. Since the bot cannot join until the owner is present, the guide calls retry logic essential. Its defaults are 5 attempts (`join_retry_attempts`) spaced 60000 ms, or one minute, apart (`join_retry_interval_ms`).